**What a parent organization's key can't do with tags**

A parent organization's key covers all of its child organizations in the Claude Platform Usage and Cost Analytics API (beta, header `analytics-usage-cost-2026-08-24`). Tags are outside its reach. Each organization defines its own tags, so a request made with the parent key gets a `400` error if it groups or filters by a project tag (`claude_project`) or by a chat and session tag (`claude_apps`). Both of these forms fail with that key:

```text
group_by[]=tags.claude_project[cost_code]
tags[claude_apps][cost_code][]=CC-4410
```

The same forms belong in requests made with each child organization's Analytics API key.